How can a developer learn ahead of a migration whether Claude Opus 5.6 will take a particular MCP connector server name? For a short name containing nothing but ASCII letters, digits, underscores, and hyphens, no change is required. For any other name, try it against the model. A failure comes back as a 400 error that spells out the naming rules, so the method for checking is simply a test request.